A catalog-cleanup service has one agent that rewrites product descriptions well. To spread the work, the developer maintains a duplicate agent definition as a helper, and must edit both whenever the setup changes.

Claude Managed Agents (beta) has an entry for this. Putting `{"type": "self"}` in `predefined_agents`, the list of agents that can be handed work, lists the agent itself so that copies of it can do the job.

```json
{
  "multiagent": {
    "type": "multiagent_20261001",
    "subagents": {
      "type": "enabled",
      "predefined_agents": [{ "type": "self" }]
    }
  }
}
```

If a session is created with agent configuration overrides, those overrides reach the agent that the session runs and also its `self` copies. An entry referenced by ID, like the old duplicate, is unaffected by them. Amazon Bedrock does not offer the `multiagent_20261001` type.